**Q: After I end a local Zoom recording from my Windows app, a process called `zTscoder.exe` shows up. I'm guessing that's Zoom making the MP4?**

You guessed right. According to the Windows Meeting SDK guide in the partner-built Zoom plugin (anthropics/knowledge-work-plugins), Zoom uses `zTscoder.exe` to convert a local recording to MP4 after the app calls `StopRecording()` on `IMeetingRecordingController`. The guide refers to it as the encoder process. An app can monitor it to learn when the recording is ready, and the guide's example stores the name in a constant for that purpose:

```cpp
const std::wstring encoderProcess = L"zTscoder.exe";
```

The example treats conversion as finished once that process has been seen running and has since gone away.